While reviewing a pull request, a senior developer notices that the cleanup job logs the identifier of each storage entry it removes from the company's Claude organization. The response carries two fields with identical values, and the author picked the shorter name.

The reviewer should ask for the longer one. The job calls Delete External Storage, a beta Claude API endpoint (`DELETE /v1/organizations/external_storage/{external_storage_id}`), which returns a `BetaDeletedExternalStorage` object when it succeeds. In that object `id` is deprecated, and `external_storage_id` is the field to use. Switching changes nothing in the logs, since `id` always has the same value:

```json
{
  "id": "estrg_01SDCCSbTxrXDpWc1phhtcfK",
  "external_storage_id": "estrg_01SDCCSbTxrXDpWc1phhtcfK",
  "type": "external_storage_deleted"
}
```

The fix is a one-word edit: read `external_storage_id` from the response wherever the code currently reads `id`.